**How to configure the agent toolset for a Managed Agents agent in Java**

This procedure attaches the agent toolset to a Claude Managed Agents agent with the Java SDK, disables both web tools and applies the `auto` permission policy. Check your dependency first, because `auto` needs Java SDK 2.63.0 or a later release.

1. Start a `BetaManagedAgentsAgentToolset20260401Params` builder. The finished object is what you pass to `.addTool(...)` on `AgentCreateParams.builder()`.
2. Call `.defaultConfig(...)` to supply the default settings for the toolset. The permission policy goes here, as a `BetaManagedAgentsAutoPolicy` inside `BetaManagedAgentsAgentToolsetDefaultConfigParams`.
3. Call `.addConfig(...)` once for each tool that needs its own settings. Switching off `web_fetch` and `web_search` takes two calls, each with its own config class.

```java
var toolset = BetaManagedAgentsAgentToolset20260401Params.builder()
    .defaultConfig(BetaManagedAgentsAgentToolsetDefaultConfigParams.builder()
        .permissionPolicy(BetaManagedAgentsAutoPolicy.builder().build())
        .build())
    .addConfig(BetaManagedAgentsWebFetchToolConfigParams.builder().enabled(false).build())
    .addConfig(BetaManagedAgentsWebSearchToolConfigParams.builder().enabled(false).build())
    .build();

var agent = client.beta().agents().create(AgentCreateParams.builder()
    .name("Coding Assistant")
    .model(BetaManagedAgentsModel.of("claude-opus-5-6"))
    .system("You are a helpful coding assistant.")
    .addTool(toolset)
    .build());
```

Every Managed Agents class in this snippet is imported from `com.anthropic.models.beta.agents`. The variable `client` is an SDK client, such as the one returned by `AnthropicOkHttpClient.fromEnv()`.

Keep the two builder methods distinct when you edit the code later. A setting meant as the toolset's default belongs in `.defaultConfig(...)`, while a setting for one named tool, such as `enabled(false)` for `web_search`, belongs in that tool's `.addConfig(...)` entry.